**Say five events land while my agent's model is still chewing on a slow one. Are they all just stuck in line behind it?**

They don't have to be. Under the MCP Events extension (SEP-3415, created 2026-10-05, Final), this is handled on the client side rather than in the protocol. When several events arrive while the LLM is busy, the client SDK can prioritize them by event type, severity or recency. The situation you describe, where a slow-to-process event delays later ones, is head-of-line blocking. The SDK can address it by keeping a queue per subscription and letting the agent framework process events concurrently or by priority. These are options open to an SDK, not required behavior.